**Q: Project files missing after an import into Claude Desktop on 3P. Export came from a version before 6.28899.2, project never merged into another. Steps?**

Update Claude Desktop on the old device and export again. If a chat or task is also missing files, delete it on the new device before you import, after saving anything in it that you need, since deleting it removes what you added since the import.

Then import the new file on the new device. The **Review** step may show **Nothing new to import**. Click **Import** anyway, and then click **Import as my own**. The import adds the missing files to the project's folder. This route works only for a project that wasn't merged into another project.